**I'm tired of pasting the same background about my preferences and how I work into every new chat with Claude. Is that the kind of problem skills are meant to fix?**

Yes, that is the problem Anthropic's "Complete Guide to Building Skills for Claude" describes. A skill is a folder of instructions that teaches Claude a task or workflow, and the guide calls skills one of the most powerful ways to customize Claude for your specific needs. Without one, you end up re-explaining your preferences, processes and domain expertise in every conversation. With one, in the guide's words, you "teach Claude once and benefit every time."